Amazon Q in Connect, Amazon Connect's Claude-powered assistant, gives end-customers faster and more consistent support experiences, according to Anthropic's case study. Instead of waiting 30 minutes for answers, they receive instant, personalized responses based on their full context and history. If they do need to speak with an agent, they connect with someone better equipped to help thanks to AI assistance, which avoids transfers and repeat explanations.